Version 27 is the number to remember when preparing to use Claude from Apple's Foundation Models framework. The app must run on watchOS 27, visionOS 27, macOS 27, or iOS 27, since their framework versions support server-side language models, and it must be built with Xcode 27. All five are betas. These are the prerequisites of Claude for Foundation Models, the Swift package that is in beta as well.